**Where Claude Code accepts a bypass-permissions default**

User settings, managed settings and the `--permission-mode` flag were the places to select the `bypassPermissions` mode after Claude Code 2.1.257, released September 1, 2026. A project whose `.claude/settings.json` or `.claude/settings.local.json` asked for that mode by default no longer got it, just as those two files cannot make `"auto"` the default. The entry that the release began ignoring in them was `defaultMode: "bypassPermissions"`.